**Why can't our ZDR organization see contribution metrics in Claude Code analytics?**

Contribution metrics in Claude Code analytics are not offered to organizations with zero data retention (ZDR) enabled. The reason is the one that also keeps those organizations from linking the Claude GitHub App to their Claude organization: Anthropic would need to store the organization's GitHub connection, and ZDR doesn't allow that storage. So the missing metrics don't point to a mistake in your GitHub permissions. They follow from the ZDR setup. If your organization needs GitHub linked, your Anthropic account team is who to contact about your ZDR configuration.